A technology coordinator for a regional logistics company read about automatic removal of stale conversations from employees' computers and wanted to know whether it was something her company could use already or only a preview of things to come.

According to Anthropic's changelog entry dated Sep 10, 2026, session retention was available at that time for organizations that run Claude Desktop on third-party (3P). That deployment sends model inference through a provider the organization configures, so her first check was whether her company uses it. If it does, an admin can set chatSessionRetentionDays, coworkSessionRetentionDays or codeSessionRetentionDays to a number of days, and idle sessions of that kind are then permanently deleted from people's devices, together with the files the app stored for them.